# Worked Example: Saving a Managed Agent's Output Files in C#

An agent in a Claude Managed Agents session (beta) has written a script and a report to `/mnt/session/outputs/`. To get them onto your machine, list the files scoped to that session and download each one. The C# code below assumes an existing `client` and `session`.

```csharp
var outDir = Directory.CreateDirectory(Path.Combine("session_files", session.ID));
var files = await client.Beta.Files.List(new() { ScopeID = session.ID, Betas = ["managed-agents-2026-04-01"] });
await foreach (var file in files.Paginate())
{
    if (file.Downloadable != true) continue;
    using var download = await client.Files.Download(file.ID);
    await using var target = File.Create(Path.Combine(outDir.FullName, file.ID));
    await (await download.ReadAsStream()).CopyToAsync(target);
    Console.WriteLine($"{file.ID} {file.Filename}");
}
```

The listing call takes the session's ID as `ScopeID`. That parameter works only together with the `Betas` value `managed-agents-2026-04-01`, so pass both. `Paginate()` then supplies the files to `await foreach`.

Inside the loop, anything whose `Downloadable` property is not `true` is skipped. Notice that listing goes through `client.Beta.Files` while the download itself is `client.Files.Download(file.ID)`. `ReadAsStream()` yields the content, and `CopyToAsync` writes it into the local file.

The local path is built from `file.ID`. `file.Filename` was picked by the agent or by whoever uploaded the file, so your code didn't control it. The example only prints the name next to the ID, which lets you tell which saved file is which.

If the report is absent when you run this right after the turn ends, list again. A few seconds can pass between the session going idle and its files appearing in the listing.